Practitioners and leaders who have not yet applied Claude to security work are the people Anthropic and its partner Tenex had in mind for one of their workshops. That group includes staff in vulnerability management, in governance, risk and compliance, in identity and access management, in cloud and infrastructure security, in application and product security, and in security operations and incident response. The workshop built for them is called "Claude for Security Leaders: Cyber 101 Virtual Workshop with Tenex."